**Q: Is it true that Blank Metal gets on-brand decks out of Claude Cowork without someone fixing the styling each time?**

Yes, according to Chief Revenue Officer Elli Rader. Blank Metal uses skills, which are reusable packaged solutions for Claude, and it has embedded its brand voice and visual guidelines in them. As a result, decks, docs and deliverables that come out of Claude Cowork align automatically, and nobody applies the guidelines individually. Branding is one case of a wider habit: the firm built a set of internal skills to remove friction points, and anything that can be packaged into a reusable skill gets shared across the organization. Rader added that the team also builds artifacts, dashboards and HTML-based visualizations for client presentations.